Zero input tokens is what an old per-turn reminder costs after the Claude API has cleared it, and the model no longer reads it either. A Claude Fable 5.1 agent loop therefore has no token reason to prune its past reminders: add a new one every turn and leave the previous ones untouched in `messages`. This holds for reminders sent as turn-scoped system messages, the beta feature set with `clear_at: "next_user_message"` and enabled by the header `mid-conversation-system-clear-at-2026-08-21`.